**Q: We have live sessions with files in `/workspace`. What happens to them if I flip `egress.mode` from `gateway` to `closed` on self-hosted Claude Managed Agents for Kubernetes?**

They are at risk. After a change to or from `closed` or `gateway`, existing sandboxes stop working, and replacing those sandboxes deletes their `/workspace` files. Your change touches both modes, and a move between `publicInternet` and either one has the same effect.

Switching an existing install to `closed` permanently deletes every session's `/workspace` files, even for sessions that have finished. Let running sessions finish and copy out the files you need before you apply it.

On future installs, settle `egress.mode`, the `cma-values.yaml` setting for what sandboxes can reach, before you run real sessions.